`--agent`, `--environment-id` and `--title` are the flags given to `ant beta:sessions create` when the `ant` CLI starts a Claude Managed Agents session. They carry the agent ID, the environment ID and the session's title.

```bash
ant beta:sessions create \
  --agent agent_011CYm1BLqPXpQRk5khsSXrs \
  --environment-id env_01595EKxaaTTGwwY3kyXdtbs \
  --title "Summarization task"
```

The output includes an `id`, such as `session_01JZCh78XvmxJjiXVy3oSi7K`. Keep it, because the `ant beta:sessions:events` commands that follow take it as `--session-id`.